**Q: Our scripts launch Claude Code with `--bare`. Does the system prompt still get recorded and reused like in a normal session?**

No. A normal Claude Code session records the system prompt on the conversation's first request and reuses it until compaction. Bare mode reverses that default: outside of cloud sessions, recording stays off. This holds for both ways of entering bare mode, passing `--bare` or setting the environment variable `CLAUDE_CODE_SIMPLE=1`.

To get recording in bare mode, request it explicitly with `--system-prompt-snapshot on`:

```bash
claude --bare --system-prompt-snapshot on
CLAUDE_CODE_SIMPLE=1 claude --system-prompt-snapshot on
```

Although `on` is the flag's default value, a bare-mode session outside the cloud records only if you actually pass it. The flag requires Claude Code v2.1.257 or later.